Pre-built Agent Skills, which Anthropic provides for PowerPoint, Excel, Word and PDF tasks, and custom Skills, which you create yourself, operate in the same way. After a Skill of either kind is available in your environment, Claude applies it automatically whenever it is relevant to your request. Who authored the Skill does not change this behavior.